The office manager of a Manchester landscaping firm wants to check where the assistant keeps the facts that the firm is British and invoices in pounds. In Anthropic's Small Business plugin, these facts live in three fields of the `## Business context` block. The `smb-onboard` skill captures them, and their format is set in `skills/smb-onboard/reference/onboard-checklist.md`:

```
- **Country:** <ISO 3166 two-letter code, e.g. GB, AU, NZ, US, CA>
- **Currency:** <ISO 4217 code the business invoices in, e.g. GBP, AUD, USD>
- **Financial year end:** <day and month, e.g. 30 June, 31 March, 31 December>
```

Country is a two-letter ISO 3166 code, so the manager should see `GB`. Currency is the ISO 4217 code for the currency the business invoices in, here `GBP`. Financial year end is written as a day and a month. The plugin's skills take amounts, dates in prose and periods from these values.